The ICD-10-CM Coding Skill in the Claude for Healthcare plugin takes a clinical note, such as a visit note, encounter summary or discharge note, and returns the diagnosis codes a coder would submit on the claim for that encounter. Three parts make up its method. Claim selection decides which conditions belong on the claim, documented specificity codes exactly what the clinician wrote, and verified lookup confirms every code against a current ICD-10-CM source.